With the Bash sandbox turned on in Claude Code, a hook that posts to a web endpoint needs that endpoint's host listed in `sandbox.network.allowedDomains`. The host comes from `url`, the only required field that is specific to HTTP hooks (`"type": "http"`). Extra request headers go in `headers`, the environment variable names permitted in them go in `allowedEnvVars`, and the outcome of a hook failure is chosen with `onFailure`. Those three can be omitted, and the common hook fields apply as well.